Skill and plugin security scanning in Claude Enterprise holds back a new skill or plugin until its scan passes or ends in a warning. Updates follow the same rule as first versions. While an update waits, members can continue with the previous version if the skill or plugin says that version is still available.